**`managed-agents-2026-04-01` and web domain restrictions**

`managed-agents-2026-04-01` is the beta header for restricting web search and web fetch domains in Claude Managed Agents. The feature controls which sites an agent's `web_search` and `web_fetch` tools can reach. It is listed as stable on these platforms:

- Claude API
- Claude Platform on AWS
- Claude Models on Google Cloud (Anthropic managed)
- Claude Models on Google Cloud (Google managed)
- Microsoft Foundry

Supported models include `claude-opus-5-6`, `claude-sonnet-5-6` and `claude-haiku-5-5`.